**My worry is that an Anthropic engineer could open our prompts out of curiosity and no record would exist. Under Access Transparency, what stops that?**

Access Transparency has two design principles that address this. First, the grounds for access are limited: Anthropic personnel access customer content only for safety review or incident response, and human access happens only under a published reason code. Curiosity is not one of those purposes. Second, the recording is built into the tools. Anthropic's internal tooling that can reach your covered content (eligible prompts and responses from the Claude Messages API or Claude Code sessions) is instrumented to emit an event on each view. With Access Transparency enabled, that view reaches you as an `anthropic_access` activity in the Compliance API Activity Feed.